**Q: I assumed I'd have to pay up front before I could even try the Claude API. Is that right, or can I test it first?**

You can test it first. New accounts on Claude Platform come with a small amount of free credit meant for trying out the Claude API, so your first requests can run on that credit.

The free amount is small and intended for testing. After it, you add credit yourself in the Claude Console at platform.claude.com. That is the same site where you get your API key, so both the key and the credit top-up are handled in one place: sign up, grab a key, experiment with the starter credit, then add more in the Console when you want to keep making calls.